**`JSONRPCErrorResponse` and `inputResponses` validation in MCP SEP-2322**

`JSONRPCErrorResponse` is the reply a Model Context Protocol server should send for protocol errors under SEP-2322 (Multi Round-Trip Requests, Final, created 2026-02-03). These include malformed JSON, an invalid schema, or an internal server error that prevents processing, and the reply carries an appropriate error code and message. The server SHOULD validate that the client's data is a valid `inputResponses` object, the client's answers to the server's input requests, and that its contents can be parsed correctly. The current specification has the authoritative requirements.